**Q: I need actual potency numbers for a compound against a target, and I need to know which paper they came from. Can Claude pull that from ChEMBL?**

It can, through the `get_bioactivity` tool of the ChEMBL connector. This tool retrieves quantitative activity measurements for compound-target interactions, specifically IC50, EC50, Ki and Kd values. The numbers arrive with context: assay descriptions, pChEMBL scores, confidence ratings, and literature references from peer-reviewed journals. The references cover your second requirement. A prompt to Claude that calls for this data is "What compounds have been tested against the BCL2 protein? Show me the most potent ones with their bioactivity data".